An agency strategist, Lucía, receives a generated brand guide with sections marked high, medium and low confidence. She wants to see how those ratings are decided and what structure the document is supposed to follow.

The guide came from the guideline-generation skill in Tribe AI's Brand Voice plugin, found in Anthropic's knowledge-work-plugins GitHub repository. The skill lists two reference files:

- `references/guideline-template.md` is the complete output template, with all sections, field definitions and formatting guidance.
- `references/confidence-scoring.md` holds the confidence scoring methodology, thresholds and examples.

Each file backs a step of the workflow. Findings are merged into one document following the template, and each section is then scored with the methodology. For her question about ratings, Lucía reads `confidence-scoring.md`, and for layout and field meanings she reads `guideline-template.md`.